The same gap in a Claude workspace's rate limit listing can mean two different things. In one mode of the Rate Limits API, a missing group simply has no workspace override, and the organization's limit carries down to the workspace. In the other, a missing group is either not applicable to the workspace or has no organization limit at all. Check how the request was made: the first reading holds for the default call, the second when `include_inherited=true` was sent.